The cap on non-streaming fallback retries was a limit associated with Claude Code v2.1.110, and version 2.1.111 reverted it. Anthropic's changelog for Claude Code gives the reason: the cap "traded long waits for more outright failures during API overload". After the revert, that v2.1.110 limit on retries no longer applied.